**My filter skips any Activity Feed event lacking `transparency_log_leaf_index`, since those are just old ones. Safe?**

Only for a specific set. With the Access Transparency transparency log (beta), your pre-log history consists of the events that were served without an index on your verifier's first run. Note which events those were.

After that, the rule is strict: while your organization is enrolled in Access Transparency, no event may newly appear without an index. A blanket skip would hide exactly that violation. Compare each unindexed `anthropic_access` or `cmek_preserve` event with your first-run list, and flag any that is not on it. Flag an event that previously had an index and now lacks one, too.